# How to list, switch, close and detach matters in the employment-legal plugin

The employment-legal plugin in Anthropic's claude-for-legal GitHub repository includes a matter-workspace skill for practitioners who serve several clients. A matter is one client engagement, stored in `matters/<slug>/`, where the slug is a lowercase, hyphenated name. The `Active matter:` line in the practice-level CLAUDE.md records which matter is in use. The subcommands below apply when matter workspaces are enabled; they are off by default.

```
/employment-legal:matter-workspace list
/employment-legal:matter-workspace switch <slug>
/employment-legal:matter-workspace close <slug>
/employment-legal:matter-workspace none
```

**To see your matters,** run `list`. The skill tells Claude to enumerate `matters/*/matter.md`, read each file's front-matter or first few lines for its status, and print a table with the columns Slug, Client, Matter type, Status, Opened and Active. An asterisk (`*`) marks the active matter, and anything in `_archived/*` goes under its own "Archived" heading.

**To change matters,** run `switch <slug>`. Claude is to check that `matters/<slug>/matter.md` exists and, if it does not, offer `/employment-legal:matter-workspace new <slug>`. Otherwise it edits the line to `Active matter: <slug>` and shows the matter.md summary so you can confirm you are on the right one.

**To finish a matter,** run `close <slug>`. After confirming that `matters/<slug>/` exists, Claude is instructed to append a "Closed" entry with today's date to `history.md` and move the folder to `matters/_archived/<slug>/`. When the closed matter was the active one, the line becomes `none — practice-level context only`.

**To step away from all matters,** run `none`. This sets `Active matter:` to `none — practice-level context only`, and Claude confirms with you.